Omar is prototyping an assistant for a startup's CEO. He wants working Python in which the top-level assistant hands a hiring question to a finance specialist instead of answering it alone.

The Claude Agent SDK does this with the Agent tool and a subagent, a specialist defined in `.claude/agents/financial-analyst.md` under the working directory:

```python
from claude_agent_sdk import ClaudeAgentOptions, ClaudeSDKClient

MODEL = "claude-opus-5-5"
messages = []
async with ClaudeSDKClient(
    options=ClaudeAgentOptions(
        model=MODEL,
        allowed_tools=["Agent"],
        system_prompt="Delegate financial questions to the financial-analyst subagent. Do not try to answer these questions yourself.",
        cwd="chief_of_staff_agent",
        setting_sources=["project", "local"],
    )
) as agent:
    await agent.query("Should we hire 5 engineers? Analyze the financial impact.")
    async for msg in agent.receive_response():
        messages.append(msg)
```

Allowing `"Agent"` enables delegation, the system prompt says what to delegate, `cwd` points to the project directory and `setting_sources` loads its settings. The `receive_response()` loop collects the messages for display.